**Just updated Claude Desktop on my Mac and a prompt popped up about shortcuts. What do I do with it?**

That prompt appears the first time you open the updated version, and it offers to enable the shortcuts for quick entry, the feature that lets you reach Claude from any app on your Mac. To switch on the chat shortcut:

1. Check the box labeled **Turn on shortcut** in the quick entry prompt.
2. Click "Continue."
3. Double-tap the Option key to test it.

If it worked, a text box opens where you can type a message and start a new chat. Later changes happen in **Settings > Desktop app**, or in **Settings > System** under **This computer** if you have the older Settings layout. Quick entry needs macOS 12 or later.